**Our company has ZDR on Claude Code. Does that lock us out of Claude Science completely?**

No, but it rules out chat. Claude Science, the beta set of research tools in Claude, can't be used in chat by an organization with zero data retention (ZDR) for Claude Code. Members can run it in Cowork on their own computers instead. Two configurations close off the Cowork route as well: HIPAA compliance being enabled for the organization, or a customer-managed encryption key that applies to only some workspaces. When a customer-managed key covers the whole organization, additional steps and limits apply. Before rolling it out, note that ZDR does not extend to Cowork sessions, so Claude Science work done there is outside your zero-retention coverage.